**`access_transparency_enabled` came back false. So Access Transparency is off everywhere for us, right?**

Not necessarily. In the response of the Anthropic Compliance API endpoint `GET /v1/compliance/organizations/{organization_id}/settings`, `access_transparency_enabled` tells you whether Access Transparency is on for the whole organization. When it is false, Access Transparency can still be on for individual workspaces, so false rules out only organization-wide coverage.

You can count on this setting being present. The Access Transparency setting and the HIPAA compliance setting are always included in the response, even though the endpoint normally omits settings that an organization's administrators cannot change. Both report a compliance arrangement with Anthropic, which is the exception to that omission rule.